**Tool runner (Claude SDK)**

The tool runner is a part of the Claude API's SDK that takes over tool execution. It runs the tools that Claude asks for and returns their results to Claude without the developer writing that exchange. The alternative is hand-written handling: reading `tool_use` blocks (Claude's requests to run a tool) out of each response and assembling `tool_result` blocks (the outcomes, errors included). Hand-written handling is the right pick when an application needs custom control over how its tools execute.